**A revision date in `context` never shows up as a citation**

*Our handbook Q&A runs on `claude-opus-5-6` through the Messages API. I put "Revised March 3" in the document block's `context`, enabled citations, and asked when the handbook was revised. No citation ever points to that line. Is this a bug?*

That is the intended design. Claude's citations feature draws cited passages from one place only: the text in the document block's `source`. The model does receive `context` and `title`, both optional, but neither counts as citable material. If the revision date needs a citation behind it, move it into the document text:

```json
{
  "type": "document",
  "source": {
    "type": "text",
    "media_type": "text/plain",
    "data": "Revised March 3. Staff may work remotely on Fridays."
  },
  "title": "Staff Handbook",
  "citations": { "enabled": true }
}
```